A revenue operations analyst is mapping where his company's brand material lives so he can decide which services to link. Besides Notion, Tribe AI's Brand Voice plugin for Claude Cowork has six MCP connectors, each bringing a different kind of material. Atlassian gives deep Confluence search and Jira context. Box covers cloud-stored brand docs, shared decks and style guides. Microsoft 365 spans SharePoint, OneDrive, Outlook and Teams. Figma supplies brand design systems, including color, typography and design tokens, which inform voice. Gong provides sales call transcripts and analysis, while Granola provides meeting transcripts and notes. If his company's best language shows up on sales calls and in meetings, Gong and Granola are the relevant connectors; if it sits in a Confluence wiki, Atlassian is.